Hoping for the sharpest possible judge of Claude's actions, Annika, an administrator at an engineering consultancy, entered the ID for Claude Opus 5.5. The gateway logs showed no review requests to it.

In Claude Desktop on 3P, the `autoModeClassifierModel` key selects the model for Claude Code's built-in safety check in Auto mode, where a classifier reviews Claude's actions. Three models shouldn't be used there: Claude Opus 5, Claude Sonnet 5.5, and Claude Opus 5.5. Claude Code ignores an ID that names any of them and chooses the model as if the key weren't set. Annika should enter her provider's ID for another Anthropic model that it serves, such as Claude Sonnet 5, and list that ID in `inferenceModels` if she sets that key.